# How Claude apps gateway policy reaches Claude Desktop sessions

A Claude apps gateway selects a policy for each identity provider group and keeps its settings in a `cli` or `code` block. Claude Desktop runs its tabs on embedded Claude Code sessions and routes their model requests through the gateway, but not every setting reaches every session.

**What Desktop passes down.** The gateway serves Desktop a configuration at `/user/bootstrap`, and Desktop builds each session's policy from it. The contents are the model allowlist, disabled tools, and egress allowlist derived from the matched policy's `cli` or `code` block, plus the `desktop` overlay.

Settings that an app passes when it starts Claude Code are called parent settings. Claude Code can ignore them when an admin source supplies the machine's managed settings, unless `parentSettingsBehavior: "merge"` is set. Machines that run only Claude Desktop therefore need that opt-in.

**What clients fetch themselves.** The block's remaining keys, including hooks, `env`, and scoped permission rules like `Bash(npm *)`, reach clients that sign in through `/login`. Placed under `code`, they also reach the Code tab's session when the conditions for the Code tab hold. Cowork and Chat sessions don't receive them.

**The selected source.** The selected source is the managed settings source from which Claude Code reads `parentSettingsBehavior`. Because Cowork and Chat sessions don't fetch the gateway policy, the gateway's block isn't their selected source. A Code tab session does fetch it when the settings are under `code` and the Code tab conditions hold, and the gateway's `code` settings are then selected for that session.